After each Claude Code session, Sofia runs a cleanup script by hand to clear the scratch files from her data pipeline project. She skips it on busy days, and she would like the step tied to the end of the session, with a visible note when something needs attention.

The SessionEnd hook suits this. A hook attaches your own action to an event in Claude Code, and version 1.0.85 (August 19, 2025) introduced SessionEnd for the end of a session. Sofia can attach her script to it.

For the note, version 1.0.112 (September 12, 2025) added `systemMessage` support for SessionEnd hooks. `systemMessage` is a field in a hook's JSON output for displaying warnings and context, first added to hooks in version 1.0.64 (July 30, 2025).